CREparser Lease Abstraction is a plugin listed in the Claude marketplace for working with commercial real estate leases. According to its listing, the plugin abstracts a lease, meaning that it pulls the lease's contents into a structured summary. The listing names four kinds of output: key terms, rent schedules, critical dates and risk flags. It also says that every term is linked to its highlighted clause in the PDF, which ties each extracted item to the lease wording it came from.